The `eager_input_streaming` field, which streams a tool's input without buffering, follows a simple default in the Claude API: if a request is streamed and defines user-defined tools (also called client tools), each of those tools should carry `eager_input_streaming: true`. The rule covers every client tool in the request. It has an exception for clients that have no way to handle invalid JSON, which should leave the flag off, because the API stops validating the input once buffering is disabled.